Losing the ability to call Claude is the cost of the fallback admin login in Claude Platform's `ant` CLI: its token manages the organization through the Admin API but can't call Claude. The fallback is for a sign-in that ends with `This organization doesn't allow signing in without an API key`. The usual flag, `--admin`, keeps the scopes that a sign-in normally requests and adds `org:admin` on top. After that error, rerun the sign-in commands and swap the flag for `--scope "org:admin"`:

```bash
ant auth login --profile admin --scope "org:admin"
```